**I approved `touch ~/notes.txt` in Claude Code and got `Operation not permitted` on my Mac. `touch notes.txt` worked fine. Why?**

That's Bash sandboxing blocking a write. Suppose you started Claude Code in `~/my-app`:

```bash
touch notes.txt     # creates the file in ~/my-app
touch ~/notes.txt   # fails with sandboxing on
```

Both commands passed the permission check, but your home folder is outside the folders that sandboxed commands can write to. macOS reports `Operation not permitted`, while Linux and WSL2 report `Read-only file system`. With sandboxing off, the second command creates the file in your home folder.

In auto mode, where Claude Code can approve commands for you, the sandbox blocks the same write, but Claude can then rerun the command outside the sandbox without asking you.